The lead engineer at a data-sync startup is proud of a clean, hardened codebase, so he is puzzled when a large customer delays a multi-year deal to ask about response times and documentation. Anthropic's Founder's Playbook, a guide to building an AI-native startup, explains that customers at the Scale stage want to know the organization can be a dependable infrastructure partner. In the first three stages, technical challenges centered on the codebase. At Scale they shift to everything built around it: support infrastructure, documentation and reliability guarantees that signal maturity. Larger-scale customers and institutional buyers signing multi-year contracts want these before they sign, and they hold the company to them afterward. The guide says the same AI infrastructure that got the startup this far helps build support functions with defined response times and usable documentation.